A programmer asks for a script that renames files and gets the code plus an explanation. An accountant, using a tool built for her profession, asks whatever she likes and reads Claude's answer as written. Each product accepts open requests from its end customers. On Claude Platform the first is a coding assistant, covering any feature, fix, or script, and the second is a general-purpose assistant. Both are typical examples of the promptable class, not the non-promptable one.